Tidio, the e-commerce customer service company behind the Claude-powered Lyro AI agent, is credited with three headline results in Anthropic's customer story. It automated 71% of its own customer support across live chat and email. It grew Lyro adoption by 700% in one year. It also resolved over 2 million customer conversations through AI automation. The 71% figure refers to Tidio's own support operation, not to that of its customers.